COBOL is a legacy programming language that remains in very wide production use, according to Anthropic's article "COBOL Modernization with AI: Breaking the Cost Barrier." The article gives an estimate that COBOL handles 95% of ATM transactions in the US. It also states that hundreds of billions of lines of COBOL run in production every day, and it names finance, airlines and government as the areas whose critical systems the language powers.